Two readers can look at the same summary and rate it differently because they care about different aspects of it. Many natural language processing tasks have clear, objective metrics, but summarization often does not, so judging quality is famously hard. A team planning legal summarization with Claude addresses this ahead of development by establishing success criteria, the measures used to assess how well Claude performs.